**Q: My old script posts to `/contentbody/convert/{to}` and reads the converted body straight from the response. That should still work on Confluence Cloud, shouldn't it?**

It won't. The synchronous `/contentbody/convert/{to}` endpoint was removed in April 2025, according to the API reference in the confluence plugin of Anthropic's claude-tag-plugins repository, and only the async form remains.

To convert between Confluence body formats now, post to the v1 async endpoint. The body has two fields: `representation` names the input format (`atlas_doc_format`, `storage` or `editor`), and `value` holds the content.

```
POST /rest/api/contentbody/convert/async/{to}
{"representation":"storage","value":"..."}
```

The response is `{"asyncId":"..."}` rather than the converted body. The script then has to poll `GET /rest/api/contentbody/convert/async/{id}` to collect the result.